`CLAUDE_CODE_PLUGIN_SEED_DIR` has accepted more than one seed directory since Claude Code 2.1.79. The directories are separated by the platform path delimiter, which is `:` on Unix and `;` on Windows.

```bash
CLAUDE_CODE_PLUGIN_SEED_DIR=/path/one:/path/two
```

Version 2.1.79 also improved the non-streaming API fallback with a 2-minute per-attempt timeout, preventing sessions from hanging indefinitely. Claude Code 2.1.83 later increased that timeout from 120s to 300s local.